**How do I keep track of who ran a local session after the employee's account is gone?**

*We export local sessions (the ones that run on users' machines) through the Compliance API. If someone leaves the company, do I lose the link to them?*

You keep the ID, but you can lose the email address. In a local session object from the Compliance API (Claude Enterprise organizations only), `user.id` is always set, and it persists after the account is deleted. `user.email_address` becomes `null` in two situations: the account has been deleted, or the user no longer belongs to any organization that your Compliance Access Key can read. Key your records on `user.id` and treat the email as optional. Handle `workspace_id` as nullable too, because it is `null` for a session that had no associated workspace.

```json
{
  "workspace_id": null,
  "user": {
    "id": "user_01HqRsTuVwXyZaBcDeFgHiJk",
    "email_address": null
  }
}
```